**`allowMobileSimulatorToolsOutsideSandbox` in a Bash sandboxing policy**

`allowMobileSimulatorToolsOutsideSandbox`, set to `true`, keeps Claude's iOS Simulator tools available in the desktop app under an organization's Bash sandboxing policy. Bash sandboxing has the operating system limit where Claude's shell commands can write and which hosts they can reach. Anthropic's example Claude Code policy, which requires sandboxing, sets a managed host allowlist and denies credential paths through managed settings, can switch these tools off on Claude Desktop v5.1231.0 or later, depending on where the policy is deployed. The setting has a cost: builds and apps that Claude starts with the simulator tools run outside the sandbox.